**Decision guide: finding Slack's own identifiers in the Claude Tag workspace data source**

A Terraform configuration sometimes needs the identifier that Slack itself assigns to a workspace or channel. The `anthropic_beta_claude_tag_slack_workspace` data source, part of the Anthropic Terraform provider (public beta), exposes such identifiers in read-only blocks named `slack`. The right attribute depends on what is being identified.

**When the workspace being read is the target,** use the top-level `slack` block. Its single attribute, `workspace_id`, is a String that starts with `T`, such as `T0123ABCD`. The data source's `id` is a different identifier and starts with `slws_`.

```hcl
data "anthropic_beta_claude_tag_slack_workspace" "example" {
  find_one_by = {
    slack_workspace_id = "T0123ABCD"
  }
}

output "slack_workspace" {
  value = data.anthropic_beta_claude_tag_slack_workspace.example.slack.workspace_id
}
```

**When the target is a `slack_grid_channel` level,** look inside `sources`, the block that names the settings level each setting's value comes from. Under both `sources.enabled` and `sources.environment_id`, `slack_grid_channel` contains a `slack` block with Slack's identifiers for the channel under that other workspace. It has two Strings. `channel_id` starts with `C` or `G`, such as `C0456EFGH`. `workspace_id` starts with `T` and identifies the workspace the channel is in. A full path is `sources.environment_id.slack_grid_channel.slack.channel_id`.

**When the level is `default` or `slack_default`,** there is no identifier of either kind to retrieve. For `enabled` and for `environment_id`, the nested schemas of these two levels are empty.